Two sister companies, one making garden-design software on Claude Platform and one using Claude Enterprise for its staff, share an operations developer. Her automation calls the Admin API for each from a single scheduler, and she asks whether network restrictions reach those management calls or only ordinary Claude usage.

They do reach them. IP allowlisting, currently in beta, covers the Admin API and the Compliance API in both Claude Platform and Claude Enterprise organizations. The condition is the key's scope: the call is covered when it uses a key that covers only that organization.

Each of her keys is limited to one organization, so each call is checked against that organization's list. She needs the scheduler's public address entered in both places: the Security page in the Claude Console, and **Organization and access** under **Organization settings** in claude.ai.